**Q: My instinct is that a Claude skill shared across a sales team shouldn't be tailored too tightly to one rep's routine. Does Anthropic's experience back that up?**

It matches what Anthropic business development rep John Albert advises. In his August 7, 2026 article on how Anthropic's business development team uses Claude, he recommends making skills general enough to adapt to the whole team's way of working. His reason is that segments, books (the set of accounts each rep covers) and workflows differ across reps. Because of those differences, Anthropic's business development team keeps its shared skills general enough to adapt rather than scoped to one person's routine.